Silence from Anthropic for three weeks makes the maintainer of a marina-berth reservation bot uneasy. Is nothing wrong, or has Anthropic stopped calling his server?

Two fields on the organization webhook endpoint (the registered URL that receives organization events; Claude API beta, header `webhooks-2026-10-07`) help answer that. He gets the endpoint with the Admin API under `/v1/organizations/webhooks` and reads them. A working endpoint shows:

```json
{
  "state": "enabled",
  "disabled_reason": ""
}
```

`state` has only two values, `enabled` and `disabled`. `disabled_reason` says why Anthropic disabled the endpoint, and it is an empty string in every other case. Anthropic disables an endpoint that returns a `3xx` redirect, resolves to a non-public IP address or keeps failing deliveries. It sends no notice when it does so, and events skipped in the meantime aren't sent later, so he checks `state` at a regular interval.